An account executive worries that his second emails either pressure prospects or sound timid. He wants to come across as knowledgeable while leaving the reader room to choose. The follow-up email example in the Brand Voice plugin, which Tribe AI built for Claude Cowork, shows that balance in before-after-examples.md.

The rewrite, for a fictional B2B SaaS company, closes with an offer to walk through how the benchmarks compare to the team's numbers, then adds, "The report is attached if you'd rather dig in yourself first." The annotations call this Approachable because it offers two paths, a call or self-serve reading, without pressure. They call the email Confident because sharing proprietary insights positions the sender as an expert. Its tone is medium energy (informative, not pushy) and medium formality (professional but not stiff). The executive could pair his own findings with a similar choice.